**Output format of the Claude Code rate limit status line example**

The rate limit example for Claude Code's status line, the bar at the bottom that shows a script's output, prints `[model] | segments`. The segments are whichever are available among a `5h:` percentage, a `7d:` percentage and `spend:`. With no rate limit data, as before the first API response or for users outside claude.ai Pro, Max, Ultra or a Claude apps gateway with spend limits, it prints just `[model]`. The Python ending, where `parts` holds the segments:

```python
if parts:
    print(f"[{model}] | {' '.join(parts)}")
else:
    print(f"[{model}]")
```